**Tracer providers: where the Anthropic SDK's spans come from and where they go**

In OpenTelemetry, a *span* records one operation, an *exporter* delivers spans to a destination, and a *tracer provider* is the object that creates spans and hands them to the exporter. The Anthropic SDK uses the provider that the application has registered. As a result, a line such as `client.messages.create(...)` looks the same traced or untraced. Order is the one requirement: the provider must be registered before the first call that should appear in a trace.

The smallest Python arrangement prints spans to the console:

```python
from anthropic import Anthropic
from opentelemetry import trace
from opentelemetry.sdk.trace import TracerProvider
from opentelemetry.sdk.trace.export import ConsoleSpanExporter, SimpleSpanProcessor

provider = TracerProvider()
provider.add_span_processor(SimpleSpanProcessor(ConsoleSpanExporter()))
trace.set_tracer_provider(provider)

client = Anthropic()
message = client.messages.create(
    model="claude-opus-5-6",
    max_tokens=1024,
    messages=[{"role": "user", "content": "Name three rivers."}],
)
```

`TracerProvider` lives in `opentelemetry.sdk.trace`, the processor and the exporter both live in `opentelemetry.sdk.trace.export`, and `trace.set_tracer_provider(provider)` performs the registration. Running the program prints exactly one span, called `anthropic.messages.create`. Console output serves to inspect spans before any observability platform is connected. To deliver spans to a platform, put an OTLP exporter that points to it in place of `ConsoleSpanExporter`.

The registered provider is only the default. A client that should report to a particular provider names it with the `tracer_provider` option, which in Python is a key inside the `open_telemetry` dict. Content settings go one level deeper, under `traces`:

```python
client = Anthropic(
    open_telemetry={"tracer_provider": provider, "traces": {"content_mode": "content"}}
)
```

This client sends its spans to `provider` and includes prompts and responses in them.